**How soon does a new plugin version go live?**

In a Claude Enterprise organization with content scanning on, timing varies for an organization-owned plugin that is not pinned to a version. A publish by a member or administrator takes effect when it goes through, and it pins the plugin too. A claude.ai save or Git synchronization is either held for its scan or goes live immediately. Going live immediately is also the normal result of a Plugins API upload. That immediate path, called being served at once, has a cost: members can lack the plugin while the scan runs and after it fails.